**When is plain-text guidance enough in an Agent Skill?**

*My code review Skill has no scripts, only a short list of steps. Is that too vague for Claude?*

That style is called high freedom, and code review is a good match for it. High-freedom instructions are text-based. Use them when multiple approaches are valid, when decisions depend on context, and when heuristics guide the work. For example:

```markdown
## Code review process

1. Analyze the code structure and organization
2. Check for potential bugs or edge cases
3. Suggest improvements for readability and maintainability
4. Verify adherence to project conventions
```

Picture Claude as a robot crossing an open field with no hazards. Many paths lead to success, so give a general direction and trust Claude to find the best route.